Code that reads the run history of Managed Agents deployments from the Claude API loops over an array and then checks a cursor. The array is `data`, which holds the deployment run objects for the current page. The cursor is `next_page`, an opaque string to send back as the `page` parameter, or null once the results are exhausted. Both sit at the top level of the JSON object that comes back with a 200 status from the beta List Deployment Runs endpoint, `GET /v1/deployment_runs`.